To watch Claude's responses arrive event by event while the Python SDK runs the tool loop for you, one extra keyword argument is enough. It goes beside `model`, `max_tokens`, `tools` and `messages` when the beta tool runner is created, and it makes the runner produce a `BetaMessageStream` for each turn. The keyword is `stream=True`, shown below with your own `calculate_sum` tool.

```python
runner = client.beta.messages.tool_runner(
    model="claude-opus-5-6",
    max_tokens=1024,
    tools=[calculate_sum],
    messages=[{"role": "user", "content": "What is 15 + 27?"}],
    stream=True,
)
```